A weather-app developer is budgeting time to port his Claude integration across clouds and fears rewriting its payload for each one.

Little of it changes. Anthropic's examples for the beta Create a Message endpoint of the Messages API use one body on Claude Platform on AWS, both Google Cloud options and Microsoft Foundry:

```json
{
  "max_tokens": 1024,
  "messages": [{"content": "Hello, world", "role": "user"}],
  "model": "claude-opus-5-5",
  "stream": false,
  "system": [{"text": "Today's date is 2024-06-01.", "type": "text"}],
  "thinking": {"type": "adaptive"},
  "tools": [{
    "name": "name",
    "input_schema": {
      "type": "object",
      "properties": {
        "location": {"description": "The city and state, e.g. San Francisco, CA", "type": "string"},
        "unit": {"description": "Unit for the output - one of (celsius, fahrenheit)", "type": "string"}
      },
      "required": ["location"]
    }
  }]
}
```

`max_tokens` caps the tokens generated, `system` is an array of text blocks, and each tool has a `name` plus a JSON Schema in `input_schema`. The exception is Google-managed Google Cloud, where he drops `model` (it moves to the URL) and adds `"anthropic_version": "2026-10-21"`.